A chess coaching site drops any connection that delivers no visible text for a few seconds. Since its move to Claude Opus 5.6, hard positions trigger this cutoff, and players stare at an empty analysis box beforehand.

The site requests thinking summaries with `display: "summarized"`. Claude Opus 5.5 streams each summary during the reasoning. Claude Opus 5.6 returns each summary after the reasoning ends, and the rest of the response still streams, so there is a wait with no summary text. The stream isn't silent during that wait: while the model thinks, the API sends an empty `thinking_delta` event about once a second.

Two client changes fix the site. The idle timeout should reset on any event, including the empty `thinking_delta` ones, rather than only on text. The interface should also show progress, such as an "analyzing" indicator, until the summary arrives.